`anthropic-version` is an optional string header on Update RBAC Group, the beta Claude API endpoint that lets Claude Enterprise organizations change an RBAC Group's name. A request to `POST /v1/organizations/rbac_groups/{rbac_group_id}` may include the header or leave it out. The example curl request for this endpoint includes it with the value `2026-10-21`:

```bash
-H 'anthropic-version: 2026-10-21'
```